Rule R7 in `references/science.md`, the science reference of the `k12-lesson-differentiation` skill in Anthropic's GitHub repository anthropics/k12-teacher-skills, is titled "Within-level progressive scaffolding." The skill adapts an existing lesson into below, at and above proficiency-level versions, and R7 governs how tasks are ordered inside each version. Its stated requirement reads: "Each level's worksheet sequences tasks with progressive cognitive demand."